# AI Fluency for Scientists (beta): a course profile

AI Fluency for Scientists is a Claude Academy course, currently in beta. It is a structured program that teaches people how to approach their work in an AI-fluent way. The course contains 40 lessons and takes about 3 hours in total. It does not award a completion badge.

The intended audience is working scientists in the life sciences. Bench researchers, computational scientists and clinical scientists are all included, and none of them needs prior experience with AI to start.

Individual lessons are short, running between 2 and 7 minutes each. Most of them are hands-on exercises carried out in Claude.

## What a learner can do afterwards

The course sets out three abilities as its outcomes:

- Getting help with the analysis of sensitive data without sharing that data.
- Asking for answers that can be checked, with the code, the assumptions and the sources shown.
- Handing off an entire workflow, then testing whether the result can be trusted.

## What a learner builds along the way

Three concrete products come out of the exercises. The first is a workspace in which Claude already knows the learner's research, so the learner can stop explaining it. The second is an agent that finds new papers in the learner's field and reports on them every week. The third is a benchmark of five tasks that shows whether a newly released model is better at the learner's own work.